**Links that `prUrlTemplate` leaves alone**

*I set `prUrlTemplate` in Claude Code, but some links didn't change. Bug?*

Probably not. `prUrlTemplate` is the setting that points PR links at an internal code-review tool instead of `github.com`, and it applies only to links Claude Code renders itself, in the footer badge and in tool-result summaries. Three cases are left as they are:

- A PR number that Claude writes in a message, such as `#123`, stays exactly as Claude wrote it.
- GitLab merge request links keep their GitLab URL, both in the footer badge and in tool-result summaries.
- A URL that lacks the `/pull/<number>` shape is left unchanged.

If the unchanged link fits one of those descriptions, the setting is working as designed.